A career coach has just connected her LinkedIn scheduling account to Claude and is looking at an empty message box. She is unsure whether she must learn commands or special syntax.

Taplio says that its plugin for Claude takes requests in plain language, and its marketplace listing offers three examples:

- "Turn my newsletter into a post and queue it for tomorrow morning."
- "Find three hooks that are working in my niche and draft each one."
- "How did my posts do this month, and what should I do next?"

The first reuses writing she already has and sets a time. The second combines research with drafting, and the third asks for a review with next steps. She can start with whichever fits her day. For the first, Taplio's condition applies: nothing reaches LinkedIn until she grants Claude permission to schedule or publish.